**Can a role with `aws-external-anthropic:*` on one workspace ARN do anything with encryption keys or telemetry on Claude Platform on AWS?**

A little, and only for its own workspace. The wildcard nominally includes account-scoped actions, but the workspace ARN constraint silently filters them out. That removes `CreateWorkspace`, `ListWorkspaces`, the encryption key actions and the account-scoped telemetry destination actions.

Two abilities remain. The role can attach an encryption key that is already registered to its own workspace, because that goes through `UpdateWorkspace`. And if it has a telemetry destination's ID, it can add its own workspace to that destination or remove the workspace from it.